**Our monitoring flagged a new event type, `anthropic_access`. I've never seen it. How do I find out what happened?**

That event comes from Access Transparency, and it means someone at Anthropic viewed your data. It appears in the Compliance API Activity Feed, and it refers to a person: Anthropic's automated safety monitoring systems don't produce `anthropic_access` events.

To learn why the view took place, take the event's reason and look it up in the Access Transparency reason codes, which describe the types of reasons Anthropic would access content. Bear in mind that the access may be older than the alert, since an event can reach your feed up to 2 business days after the access it records.